**Getting Claude Tag to install a dependency at the right moment**

Nothing installed in one Claude Tag session carries into the next, because the sandbox starts fresh each time. A dependency that one repository needs must be installed again whenever Claude works there. To make that happen, tie the install to the task it enables, with wording such as "install the SDK before building or running tests". Claude then performs it when a task reaches that code. The phrasing matters because the file holding the instruction, the repository's `CLAUDE.md`, is read as guidance for relevant work rather than executed automatically at startup.